Amara manages a busy community team and hesitates to add Claude to a Slack channel that sees hundreds of messages a day. She fears being charged for every message it reads, and she has been removing it from chatty channels to save money.

Reading isn't what costs money. In Claude Tag, reading a channel that Claude belongs to doesn't draw from the organization's usage balance, whether or not anyone tags it. The analytics page at `claude.ai/analytics/claude-tag` lists this activity as **Monitoring** and shows it as not billed. One cost can still arise in a channel where nobody tags Claude: when it starts a working session on its own, that session bills to the balance under **Proactive**. Turning off the channel's **Respond automatically** setting stops Claude from starting such work.